Why does a response from Claude Fable 5 or Claude Mythos 5 come without readable thinking? Since their June 9, 2026 launch, these models leave it out by default, as Claude Opus 4.8, Claude Opus 4.7, and Claude Mythos Preview do. Summaries can be requested, but the raw chain of thought cannot be obtained at all. Across turns on the same model, the application sends thinking blocks back exactly as received. The setting responsible is `thinking.display`, which defaults to `"omitted"`; `display: "summarized"` asks for the summaries.